**What OAuth adds to a remote MCP server's deployment checks**

Using OAuth on a remote MCP server adds one thing to verify at deployment: that a CIMD or DCR endpoint has been implemented. These are alternative auth flows, and the checklist asks for either of them. The requirement closes the deployment checklist in `remote-http-scaffold.md`, which refers readers to `auth.md`, another reference file of the `build-mcp-server` skill in Anthropic's `mcp-server-dev` plugin.